# Admin API keys in Claude for Government

An admin API key is a credential that lets a script read administrative data from a Claude for Government organization without anyone signing in. Owners and Primary Owners create these keys for the security, finance, or reporting tools that need the organization's audit events, its usage reports, or both. The keys are read-only. A key created in the organization admin portal reads that one organization and no other.

## What a key can read

The person creating the key sets its access under **This key can read**, where there are two choices:

| Choice | API that it opens |
| - | - |
| **Compliance activity feed** | Compliance API |
| **Usage and cost reports** | Analytics API |

Either choice can be selected alone, or both together. The selection is fixed when the key is created and can't be changed afterward. A finance tool's key that was created with only **Usage and cost reports** can't later gain the compliance feed, so reading audit events would take a new key.

The two choices are enforced separately. When a key reads only one of the APIs, the other API answers its requests with a 403 error. The finance key above receives a 403 from the Compliance API, and a key with only **Compliance activity feed** receives a 403 from the Analytics API.

## How long a key lasts

Admin API keys have no expiry date, and they aren't tied to the person who created them. A key keeps working after someone who holds it changes role or leaves the organization. Revoking the key is how to stop it in that case.